**Can I put retrieved documents in a Claude mid-conversation system message?**

*I'd like Claude to pay closer attention to my search results. Since system messages carry more weight, should I paste tool output and fetched docs into a `role: "system"` message?*

Don't. In the Claude Messages API, a system message is treated as coming from you, the application operator, and it takes precedence over user turns. Third-party material should stay out of it. Tool output, retrieved documents and similar outside content go in `tool_result` blocks.

When you use a mid-conversation system message to relay someone's input, the only person to relay is that conversation's own end user. On Claude Sonnet 5.5 and Claude Haiku 5.5, even the user's words go elsewhere: in a `text` block after the last `tool_result`.